Before turning on enforcement for a hospital scheduling app's repository, Arjun lists the surprises he wants to prevent: files that slip through with no requirement, checks that fail with **No rule applies to** a file, and renames that stop the review from running.

All three come from gaps in a Claude Approvals policy, and one habit prevents them. He covers every path with rules in the root `.claude/approvals.yml` that omit the `if` key. The first rule of the starter policy does so:

```yaml
version: 1
rules:
  - purpose: "A change takes two people. When Claude's review passes, one is enough and Claude approves."
    paths: ["**"]
    verdict: { claude: comments, seats: 2 }
    override:
      - { if: "claude/code_review = pass", verdict: { claude: approves, seats: 1 } }
```

The pattern `"**"` matches every file. The only condition sits inside `override`, so the rule itself has no `if` that could turn out false.